**Version check for newlines in foot and Alacritty**

If you run Claude Code in foot, or in Alacritty 0.16 or a newer release, Shift+Enter can add a line break without any terminal setup. Check the Claude Code version first: this behavior requires v2.1.269 or later. These two terminals are examples of a wider group, namely other terminals that support the kitty keyboard protocol. A session inside tmux still needs tmux configured for Shift+Enter, while Ctrl+J adds a newline in every terminal.